**Where Ruby gets its MCP server and stdio classes**

A Ruby developer who wants to write a Model Context Protocol server needs classes for two jobs: implementing the server itself and handling the stdio transport (communication over standard input and output). Both come from one package, the Ruby SDK for the protocol, which is published as the gem named `mcp`. In the weather server example, `weather.rb` loads it alongside the JSON, HTTP and URI libraries:

```ruby
require "json"
require "mcp"
require "net/http"
require "uri"
```